"Who You'll Hear From, and When" is the third heading of the What-to-Expect Memo, the prospect-facing note produced by the prospect-intake skill in Anthropic's Claude for Financial Advisors plugin. To fill it in, the skill tells Claude to ask the advisor for the actual next point of contact and the actual timeline. Claude is instructed never to invent a turnaround time or a name, and never to promise a specific outcome. If the advisor hasn't yet supplied these details, Claude is to ask before finalizing rather than leave a guess in place.